The night before launch, a graduate student named Amara isn't sure her Claude Code slash command is finished. The README has gaps, she has only run it on her own machine, and it moves files around.

Three Quality Standards in the marketplace guidance of the plugin-dev plugin's command-development skill (`marketplace-considerations.md`, anthropics/claude-plugins-official) match those doubts. A command should be complete: fully documented, with all features working. It should be tested, meaning it works in real environments with edge cases handled. It should be secure, with no vulnerabilities and safe operations.

The file's pre-release checklist supplies items she can tick, including "Works on macOS", "Works on Linux", "Works on Windows (WSL)", "Documentation complete" and "Security reviewed". Its atomic-operation example makes changes in a `mktemp -d` directory and rolls back if validation fails.